**What a test request needs before it is sent**

Sending any request to the Claude API, even one meant just to confirm that the connection works, depends on having one thing ready beforehand. That prerequisite is an API key, and the key must be valid. A developer who plans a connectivity test and has no key yet starts by logging in to their Claude Console account to create one.